**A tool search tool counts as non-deferred**

A tool search tool in the `tools` array satisfies the guideline to keep at least one non-deferred tool there. Non-deferred means offered to the model from the start rather than withheld by `defer_loading: true`. The guideline matters on the Claude Messages API when tools are defined by value in system messages under the `inline-tools-2026-09-15` beta header: with one such tool present, a later `tool_definition` doesn't alter the beginning of the rendered prompt. A plain custom tool such as `get_weather` serves the same purpose.